**Q: Can I pitch "cheap first pass, then retry failures at `high` effort" to my team as an accuracy improvement for Claude Opus 5.5?**

Pitch it as a cost saving. On Anthropic's SWE-bench Pro subset, Claude Opus 5.5 solved about 97% of tasks when it started at `low` effort and failures were re-run at `high`, against 95.3% with everything at `high`. That gap is small, and most of it comes from failed tasks getting a second attempt. When the failures of a single `high` run were re-run at `high`, the score came out about the same, only for more money.

What the low-first policy delivers is price: about $0.17 USD per task versus $0.29 USD. It depends on having a failure signal, such as tests, and failures take two runs' time.